A property management company maintains a tenant helpdesk built on several Claude 4-series models. Its cost estimator hardcodes one overhead number for all tool-calling requests and is off by a different amount for each model.

The estimator needs a lookup by model and `tool_choice`. When a request includes `tools`, the Claude API adds a system prompt that enables tool use. Its token counts, `auto`/`none` first and `any`/`tool` second, with at least one tool provided:

- 497/589: Claude Opus 4.6 and Claude Sonnet 4.6
- 496/588: Claude Opus 4.5, Claude Sonnet 4.5 and Claude Haiku 4.5
- 313/315: Claude Opus 4.1, Claude Opus 4 and Claude Sonnet 4

Four of these are retired with exceptions: Sonnet 4.5 remains on Amazon Bedrock (bedrock-runtime), Opus 4 and Sonnet 4 on Claude Models on Google Cloud (Google managed), and Opus 4.1 on both that Google platform and Bedrock.